**I was grabbing `response.content[0]` as the tool call. Is the first block always the one I want when the stop reason is `tool_use`?**

Don't count on it. `response.content` can hold both `text` and `tool_use` blocks, so the Python loop in the Claude Cookbook recipe "Tool search with embeddings" (November 24, 2025) iterates over all of them and checks each type:

```python
tool_results = []
for block in response.content:
    if block.type == "text":
        print(f"\nASSISTANT: {block.text}")
    elif block.type == "tool_use":
        tool_name = block.name
        tool_input = block.input
        tool_use_id = block.id
        # run the tool, then append its tool_result to tool_results
```

A `tool_use` block is Claude's request to run a tool: `name` identifies the tool, `input` holds the arguments and `id` identifies the call. The loop collects one `tool_result` per call and sets its `tool_use_id` to that `block.id`.